**Q: We run our own search index. Is there a proper block type for handing hits to Claude, or do I paste them in as text?**

There is a dedicated type. The Claude Messages API defines a search result content block with `type: "search_result"`. It has a `content` array of text blocks, a `source` string and a `title` string. You may add `cache_control` and a `citations` configuration, both optional.

```json
{
  "type": "search_result",
  "source": "https://example.com/help/returns",
  "title": "Return policy",
  "content": [{"type": "text", "text": "Returns are accepted in store."}],
  "citations": {"enabled": true}
}
```

Two details differ from a `document` block. Here `source` is a plain string, not an object with its own `type`, and `title` is not optional. The `content` array holds text blocks only.